**Tracing a change and finding who to ask**

Investigations often need three facts: when a behavior changed, the commit responsible, and its author. These can be requested in Slack from Claude Tag, because the repository it clones from GitHub arrives with every commit in its history. Ownership questions have an extra input. For a repository that maintains a `CODEOWNERS` file, Claude also reads that file when asked who owns a given path. The repository must be granted for the channel and named in the first message.